`sessions.get` and `sessions.archive` are the IAM permissions that govern session threads on Claude Models on Google Cloud (Anthropic managed), where no thread-specific permission exists. `sessions.get` authorizes listing threads, reading one, and calling these two routes for a thread's events and stream:

```
GET /v1/sessions/{session_id}/threads/{thread_id}/events
GET /v1/sessions/{session_id}/threads/{thread_id}/stream
```

`sessions.archive` authorizes `POST /v1/sessions/{session_id}/threads/{thread_id}/archive`. Of the predefined roles, only `roles/claude.admin` and `roles/claude.user` have that second permission.